**The `initial_events` field of a Managed Agents deployment**

`initial_events` is an array on a Claude Managed Agents (beta) deployment, the configured agent instance that runs autonomously. Its entries are events, and a user message is one kind. Such an event has the type `user.message` and a `content` array that can hold text blocks:

```json
{"type": "user.message", "content": [{"type": "text", "text": "Compile yesterday's orders into report.md."}]}
```